**Finding the file to import when migrating Claude Desktop**

To reuse an existing Claude Desktop configuration, an administrator takes the file from wherever it lives today. A Linux device holds it at `/etc/claude-desktop/managed-settings.json`. A bootstrap server supplies it as the JSON it returns. For Macs, it is the `.mobileconfig` profile or XML `.plist` deployed by MDM, and a signed profile or binary `.plist` needs the conversion command that the console displays. JSON written by hand needs top-level keys that match the configuration reference names exactly. All of these, plus `.reg` files, can be read by the Enterprise Admin Console.